Setting up Claude Models on Google Cloud (Anthropic managed) in a project that is already linked to your Anthropic organization leaves a new Claude Platform organization to connect. No second project link is needed, since the existing one covers the Anthropic managed and Google managed forms. Open the project on the Verification Portal's **Linked accounts** page and click **Refresh**, which reverifies it and links the new organization to yours. That connection is not reversible on your side, so first check for reasons to wait. The button appears only for projects linked through the "Link a cloud account" steps.